**Code review: a sign-in script for organization webhooks**

A teammate submitted this shell snippet for obtaining a token that manages organization webhooks in a Claude Console organization through the `ant` CLI:

```bash
unset ANTHROPIC_API_KEY
ant auth login --profile admin --admin
export ANTHROPIC_AUTH_TOKEN=$(ant auth print-credentials \
  --profile admin --access-token)
```

**Comment 1: the flag.** This is the general admin sign-in, where `--admin` adds the `org:admin` scope to the scopes a sign-in already requests. The organization webhooks endpoints take an `org:admin` token only when it is scoped to the default workspace or isn't scoped to any workspace. To get a token with no workspace scope, swap `--admin` for `--scope "org:admin"`.

**Comment 2: the profile.** Use a name other than `admin`, such as `webhooks`. Change it in both commands, so that the exported token comes from the profile you just signed in under.

Suggested version:

```bash
unset ANTHROPIC_API_KEY
ant auth login --profile webhooks --scope "org:admin"
export ANTHROPIC_AUTH_TOKEN=$(ant auth print-credentials \
  --profile webhooks --access-token)
```

**Comment 3: later steps.** The pull request description says that the same shell will then send a test message to Claude. That won't work with this credential. A profile whose only scope is `org:admin` has no ability to call Claude or to run your everyday commands. When the webhook work is finished, switch back to the profile that was active before, for example with `ant profile activate default`, and either close the shell or unset `ANTHROPIC_AUTH_TOKEN`.